Sarah Caruthers, Senior Customer Success Manager at HubSpot, described how long personalization took before Claude: "It would take me an hour, maybe even more, to create personalized content for a customer." Because of that cost, she said, she reserved personalization for key customers instead of applying it to her full book of business. HubSpot's case study reports that with Claude its customer success managers generate personalized follow-ups in minutes, where they once spent hours.